Once a request matches a Skill's description, several things can follow in order. The main instructions arrive first, read from the filesystem into Claude's context window. Any file that they reference, perhaps a form-filling guide named `FORMS.md` or a schema for a database, is read with an additional command. Any script that they mention gets executed, with only the output returned. All of these steps use bash, beginning with the read of `SKILL.md`, and together they describe how Claude reaches the content of Agent Skills on Claude Platform.